**Q: I assumed that async Claude streams in Java all land on some application-wide shared pool unless I supply my own. Is that right?**

No. By default, each client in the Anthropic Java SDK has its own dedicated `Executor` for async streaming, and that executor is a cached thread pool. It belongs to the client, and it lets a stream proceed without blocking the current thread. A call like the one below, where `client` is an `AnthropicClient` and `params` is a `MessageCreateParams`, uses that pool with no setup:

```java
client.async().messages().createStreaming(params).subscribe(chunk -> {
    IO.println(chunk);
});
```

The default applies until you replace it, either by handing an executor to `subscribe()` as a second argument or by setting `streamHandlerExecutor` on the client builder.